**Human graders**

Human graders are people who manually review and score model outputs in a prompt evaluation. Among the three grader types in Claude Academy's Claude with Amazon Bedrock course (code, model and human), they provide the most flexibility. Their drawback is that the work is time-intensive and tedious. They are useful for evaluating:

- General response quality
- Comprehensiveness
- Depth
- Conciseness
- Relevance